**"Stopped after reaching its background time limit" in Claude Code**

*Q: I'm new to running Claude Code in a cloud session. A long test run ended with a message about a "background time limit." Did my tests crash?*

That message means Claude Code itself ended the command. Unattended sessions, which include cloud sessions, `-p` runs, CI jobs, and Agent SDK applications, limit how long a background Bash or PowerShell command may run. When the time is up, Claude Code stops the command and gives this notice:

```
Background command "<description>" was stopped after reaching its background time limit
```

The stop isn't final. Claude can launch the same command again and pass a longer `timeout` so that it has more time to complete.